The `bucket_name` value for a Google Cloud External Storage (Anthropic's record of a customer-owned storage bucket in Enterprise Frontier Safeguards, in beta) has to meet these conditions:

- It is 3 to 63 characters long, using lowercase letters, digits and hyphens.
- Its first and last characters are letters or digits.
- It doesn't start with `goog` and doesn't contain `google`.
- It is new, because the Terraform file creates the bucket.

`acme-claude-retention` is an example of a well-formed name.